Eighteen models across five families can have their older turns summarized while recent turns stay word for word on the Claude API. Haiku contributes only `claude-haiku-5-5`. Fable offers `claude-fable-5`, `claude-fable-5-1` and `claude-fable-5-2`. Mythos has `claude-mythos-preview`, `claude-mythos-5`, `claude-mythos-5-1` and `claude-mythos-5-2`. Sonnet covers `claude-sonnet-4-6`, `claude-sonnet-5`, `claude-sonnet-5-5` and `claude-sonnet-5-6`. Opus spans `claude-opus-4-6`, `claude-opus-4-7`, `claude-opus-4-8`, `claude-opus-5`, `claude-opus-5-5` and `claude-opus-5-6`. Amazon Bedrock's lists are shorter. The beta feature they support is keep-tail compaction (`compact-2026-09-04`).